One misspelled word sits in the instructions of a crossword publisher's clue-checking assistant. The developer would like to correct it quietly in the current edition, with the edition number left as it is, and searches the Java client for a way to overwrite what is stored.

Claude Managed Agents does not allow that. An agent (the reusable object with the model, system prompt and tools) is versioned, and the agent object is immutable per version. A version that exists cannot be edited. The fix goes in through an update, and because the update changes the agent, it produces a new version. With the beta agents API in the Java SDK:

```java
import com.anthropic.models.beta.agents.AgentUpdateParams;

var updatedAgent = client.beta().agents().update(agent.id(), AgentUpdateParams.builder()
    .version(agent.version())
    .system("You check crossword clues for accuracy.")
    .build());
```

The corrected wording belongs to `updatedAgent.version()`. The earlier version still contains the typo.